The notes on strict tool inputs in two Claude API streaming guides apply only to models later than Claude 5.5. Strict tools are those declared with `strict: true`, and the guides in question are "Streaming messages" and "Fine-grained tool streaming". The notes do not describe Claude Mythos Preview, nor any model with a version number of 5.5 or lower, such as Claude Opus 5.5 or Claude Haiku 5.5. The restriction concerns those particular notes.